At an insurance company, a small platform group owns the overall quality of a claims assistant, while the billing and policy teams each write instructions for their own part. Nobody has a test set yet, so nobody can tell whether a redesign helps or hurts.

The Claude API skill `/claude-api build-eval` can help at both levels. An eval is a set of test tasks used to measure an agent's performance. According to Anthropic's October 22, 2026 article on folding subagents, the skill can help create a first end-to-end set owned by the central team, or the small evals that each team ships with its own skill. That matches the structure Anthropic says it has seen work: one shared end-to-end set, plus smaller sets shipped with each skill. The platform group need not start large, since the article says even 10 golden examples is enough to begin.